A classroom aide passing out three versions of a handout needs to know who gets which, yet nothing on the sheets says easy or hard. That is by design in Anthropic's `k12-lesson-differentiation` skill, which treats grade-level labels as teacher words. On a student document the tier is called **Group A** (below), **Group B** (at) or **Group C** (above). The `title` carries the group letter, following the subject template. The `eyebrow` has no level wording and stays in this form:

```
"[Grade] [Subject] · [standard_code]"
```

To match letters to levels, the aide should look at the teacher plan. Its tier labels, such as "Below (Group A)", are what carry the association.